**Why an agent's ID may stop matching your server's list**

Deleting and recreating a Slack channel gives its Claude Tag agent, Claude's identity in that channel, a different ID. Sharing the channel with another workspace in your Enterprise Grid, or ending that sharing, can alter the ID too. Whenever that happens, an authorization server that admits only specific agents needs its list updated, and each new entry should first be checked against the **Subject prefix**, the start of `sub` that identifies your organization. This practice, accepting only the full subjects of your own agents, is the approach to take wherever your use case permits it.